**A property that vanished from two TypeScript parameter types**

Neither retrieving a model nor listing models through `client.models` has a place for beta headers in the Claude TypeScript SDK for API version `2026-10-21`. The `betas` property was taken out of both `Anthropic.ModelListParams` and `Anthropic.ModelRetrieveParams`. The argument object can stay unchanged once the call is made on `client.beta.models`.

```typescript
// Before
const page = await client.models.list({ betas: [beta] });

// After
const page = await client.beta.models.list({ betas: [beta] });
```